**How to ship a behaviour change to the Anthropic SDK for C#**

These steps follow the CLAUDE.md contributor guide in the anthropic-sdk-csharp repository, Anthropic's official C# SDK.

1. **Write a test that demonstrates the change.** It must fail before your change and pass after it. If you add an internal class, give that class unit tests of its own rather than relying only on end-to-end coverage.

2. **Assert on what goes over the wire.** When the code shapes requests, check the exact body and headers that are sent, since that is what makes such a test meaningful. Keep shapes that the real API would reject out of your fixtures. If you capture headers from a real socket, expect them to arrive comma-folded into a single line.

3. **Isolate shared process state.** A test that mutates environment variables joins a collection that is defined with parallelization disabled:

   ```csharp
   [Collection("EnvVarMutating")]
   ```

   A test that redirects `Console.Error` shares another collection, so that such tests don't interleave with each other:

   ```csharp
   [Collection("console stderr")]
   ```

   In both cases the test restores whatever it changed.

4. **Commit in Conventional Commits format.** Prefixes such as `feat(scope):`, `fix(scope):`, `chore`, `docs` and `refactor` drive release-please, the release tool, and the changelog.

5. **Describe the pull request.** State what was wrong, ideally with a short before/after, then what changed, then what gives confidence: the failing-then-passing test from step 1 and any manual verification. Call out behaviour changes and anything that you left unverified.